When fetching an organization's webhook endpoint from the Claude API yields `404`, two access conditions are worth checking. First, confirm that the request sends `anthropic-beta: webhooks-2026-10-07`, since leaving it out produces that status. Second, confirm that Anthropic has enabled organization webhook endpoints for the organization, since the same status comes back until then. Both conditions apply to the beta operation Get Organization Webhook Endpoint, `GET /v1/organizations/webhooks/{webhook_endpoint_id}`.